**Getting unbuffered tool input from a tool runner in Python or TypeScript**

A developer streaming with the Claude SDK's Tool Runner (beta) may want a long tool parameter, such as a file body, to arrive fragment by fragment. How to ask for that depends on language and version. A TypeScript project on an `@anthropic-ai/sdk` release older than 0.136.0 copies the tool and adds the flag:

```typescript
const tool = { ...betaZodTool({...}), eager_input_streaming: true }
```

Version 0.136.0 and later make the spread unnecessary, because both `betaZodTool()` and `betaTool()` take `eager_input_streaming` as an option. Python code supplies it as a decorator argument, `@beta_tool(eager_input_streaming=True)`.